A phone call interrupted Mei, a tenant administrator at a public university system, while she was linking her directory to Claude for Government. She had clicked Done without copying the secret, and now the table shows just a few characters of it.

The SCIM secret token, which the identity provider uses to authenticate when pushing users and groups, is displayed in full only once, immediately after creation. From then on, the token table offers only a short hint made of the last few characters. Mei's fix is to click **Generate token** again on the Identity and access page, copy the new value into her identity provider's *Secret Token* (or equivalent) field before clicking Done, and revoke the token she lost.